**If web tools aren't set up, my self-hosted Claude Managed Agents server will complain, right?** *I'm relying on errors to tell me what still needs configuring.*

That only works for some agents. One that names a web tool and leaves it on can't be saved until web tools are set up, so you notice at once. One that uses the default toolset gives no such signal: it runs without web tools, and you get no error.

Web tools are off after installation, so confirm the server setting directly if your agents need them. Check your inference provider as well, because web tools depend on it, as fast mode does.